**Q: The Anthropic Terraform provider wants an organization ID. Where do I find it, and can the provider just pick it up from my environment?**

On the Claude API, the `anthropics/anthropic` provider (beta) requires `organization_id`, and the provider block is the only place that sets it. To feed it from the environment, declare a Terraform variable and pass that in:

```hcl
variable "organization_id" {
  type = string
}

provider "anthropic" {
  organization_id = var.organization_id
}
```

Then set `TF_VAR_organization_id` in your shell or pipeline. The value is a UUID, which you'll find on the Organization settings page in the Claude Console. If you use the Anthropic CLI, `ant auth status` shows the same ID after you've logged in.